Three questions settle whether over-delegation calls for new tool text. Is Claude Fable 5.2 starting more subagents than the tasks need? If not, leave things alone. Do the system prompt, skills or agent files tell it to delegate? Those lines come under review before anything else. Does the harness invite delegation, with subagents consuming a large share of tokens? That is where a new subagent tool description helps most, whereas a plainly described tool with no other prompt asking for delegation probably doesn't need one.